`no route for host` is an error in the proxy's log for an MCP tunnel in Claude Enterprise. On Docker Compose, fix it by adding a route to `config/mcp-proxy.yaml` for each name listed under `servers` in `config/tunnel-client.yaml`. After you edit the file, apply the change. For a tunnel from the research preview, this fix applies only on release 3.0.0 or later.